Sometimes a Go module from a host like `go.example.com` is available in a `limited` Claude Managed Agents (beta) sandbox because `proxy.golang.org` has that version cached, and the checksum lookup is the sole failure. No `allowed_hosts` entry or `GOPRIVATE` value is needed here. For a trusted host, the agent runs `go env -w GONOSUMDB=go.example.com`. A session that also sets `GOPRIVATE` must repeat each of those hosts in `GONOSUMDB`:

```bash
go env -w GOPRIVATE=private.example.com
go env -w GONOSUMDB=go.example.com,private.example.com
```